The Docker Compose backup test for self-hosted Claude Managed Agents is one chained command that creates a second database and loads the backup into it. Run it in the Compose directory with the stack still running, and replace the backup and key file names with your paths:

```bash
docker compose exec -T postgres sh -c 'psql -U "$POSTGRES_USER" -d postgres \
    -c "DROP DATABASE IF EXISTS ${POSTGRES_DB}_restored" -c "CREATE DATABASE ${POSTGRES_DB}_restored"' \
  && age -d -i cma-backup.agekey cma_server-<old-version>.dump.age \
 | docker compose exec -T postgres sh -c 'pg_restore -U "$POSTGRES_USER" -d "${POSTGRES_DB}_restored" --no-owner --exit-on-error'
```

Don't edit `$POSTGRES_USER` or `$POSTGRES_DB`, because the container sets them.